The board-minutes skill in Anthropic's corporate-legal plugin (repository anthropics/claude-for-legal) classifies board minutes as a corporate record that is not privileged. It therefore tells Claude not to apply the work-product header to the minutes as circulated. The work-product header is the label, defined in the plugin's configuration, that the skill does place on its drafting notes, placeholder flags and review checklist.